`anthropic[vertex]` is the Anthropic Python SDK installed with its Vertex AI extra. The bracketed `[vertex]` part adds the specific components needed to connect to Google Cloud's Vertex AI platform, so Python code can call Claude there. In the Claude Academy course "Claude with Google Cloud's Vertex AI", the installation runs as a magic command in a Jupyter notebook:

```bash
%pip install "anthropic[vertex]<1"
```

The `<1` keeps the package below version 1. The course stays on that version range because newer package versions reject settings it teaches later, such as temperature and prefilled assistant messages.